With no user profile and no `connection_id` to point to, an app that signs people in with Claude (in beta) needs another way to say what it wants revoked. It sends the token itself, in the revocation request's `token` parameter. Public clients, which send no client assertion, add `client_id` and nothing more. A public client that passes `user_profile_id` or `connection_id` is refused by the revocation endpoint with the error `unauthorized_client`.